**Q: Does the whole Admin API work on Claude Platform on AWS? I have scripts written against it and assumed they'd carry over.**

Only part of it does. Claude Platform on AWS offers four groups of Admin API routes:

- Workspaces, under `/v1/organizations/workspaces`
- External keys (encryption keys), under `/v1/organizations/external_keys`
- Telemetry destinations, under `/v1/organizations/telemetry_destinations`
- The Usage and Cost Analytics API: `/v1/organizations/analytics/usage` and `/v1/organizations/analytics/cost`

Any other Admin API route is unavailable on this platform. Review your scripts against those four groups, since calls outside them have no IAM action mapped and the gateway denies unmapped routes.